Streamlined analysis, automated reporting and better forecasting accuracy are the three outcomes that Anthropic describes for finance functions that adopt AI. Finance teams reach them with agentic tooling, according to Anthropic's Enterprise AI Transformation Guide, which lists finance among the popular areas for a pilot project. The product that the guide names as an example of this tooling is Claude for Financial Services.